**What level do I link at on each cloud, and can any developer on my team do it?**

Anthropic's linked cloud accounts come in three kinds: an AWS account, a Google Cloud project, and an Azure subscription. Those are the units whose ID you enter in the Verification Portal, where organizations request Anthropic's programs.

The proof of ownership needs an administrator. After the ID is entered, a short setup has to be run inside your cloud, and only someone who administers that account, project, or subscription can run it. The portal checks the result, and because of that restriction, a completed link shows Anthropic that the account is yours. If you aren't an admin of the account, bring in the person who is for that step.